**I'm scheduling change windows for moving a Claude Tag channel resource to another Slack channel. How many Terraform applies should I budget?**

Three, each editing the `anthropic_beta_claude_tag_slack_channel` block:

1. Set `deletion_protection = false`, and add `enabled = false` if Claude is on in the old channel.
2. Put the new channel's IDs in `slack`.
3. Set `deletion_protection = true` and the `enabled` value that the new channel needs.

If the first apply set `enabled = false`, Claude is off in the new channel between the second and third applies. The second apply removes the old channel from Claude Tag permanently, so export any transcripts you need before it. The Claude Tag API is in beta, for Claude Enterprise organizations only.